**Communication and file ownership in Claude Code agent teams**

Teammates in a Claude Code agent team, the experimental feature (disabled by default) in which a lead manages multiple sessions, message each other directly. They also share a task list when they have the Task tools. One thing agent teams don't do is isolate teammates in worktrees, the separate git checkouts that give a session its own copy of the files. Partition the work so that each teammate owns a different set of files.